**`x-order` and other custom keywords in `response_format` schemas**

`x-order` is an example of a custom keyword, one that JSON Schema does not define. Including such a keyword in a `response_format` schema sent to Claude's OpenAI SDK compatibility layer yields a 400 error, unless the model is a Claude 5.5 or earlier model. The layer makes an exception for `nullable`, accepting it on strings, numbers, booleans, arrays, and enums. That exception stops at objects, at positions next to `anyOf`, `allOf`, or `$ref`, and inside `allOf`, where `nullable` also returns a 400 error.